`Bedrock\Client::withApiKey('your-bearer-token', 'us-west-2')` shows the argument order in Anthropic's PHP SDK: the Amazon Bedrock bearer token comes first and the region comes second.

```php
use Anthropic\Bedrock;

$client = Bedrock\Client::withApiKey('your-bearer-token', 'us-west-2');

$message = $client->messages->create(
    maxTokens: 1024,
    messages: [['role' => 'user', 'content' => 'Hello!']],
    model: 'us.anthropic.claude-opus-4-6-v1',
);
echo $message->content[0]->text;
```

Because this model is numbered 4.6, pin an SDK version from before API version `2026-10-21`. Models numbered 4.6 or lower don't support that version on Bedrock and can return a 400 error.